An agent built on Claude can be given memory that lasts from one session to the next by connecting it to Mem0. That carry-over between sessions is called persistent memory, and it is the purpose named in the integration's tagline, "Persistent memory for AI agents & assistants". The Claude marketplace page for Mem0 is found at claude.com/marketplace/plugins/mem0.